MCP tunnels support two products: Claude Platform and Claude Enterprise. With either one, a tunnel lets Claude use Model Context Protocol (MCP) servers that sit inside your private network. Claude Platform covers the apps and agents you build with the Messages API or Claude Managed Agents, and tunnels there are in research preview. Claude Enterprise covers the members of your organization who work in claude.ai, and tunnels there are available.